**Reading mail from an action handler**

A TypeScript handler for a one-click Action in the Claude Agent SDK email-agent demo can list the inbox with `getInbox({ limit?, includeRead? })`, search with `searchEmails(criteria)` or `searchWithGmailQuery(query)`, and fetch messages with `getEmailsByIds(ids)` or `getEmailById(id)`. The single-ID lookup may resolve to `null` instead of an `Email`. All five methods belong to `emailAPI` on the `ActionContext`, which also holds the `sessionId` and resembles `ListenerContext`.

```typescript
const inbox = await context.emailAPI.getInbox({ limit: 10, includeRead: true });
const email = await context.emailAPI.getEmailById(params.emailId);
if (email === null) {
  return { success: false, message: "Email not found" };
}
```